During a test, an intern at a landscape-design app downloads a garden sketch from a workspace where file handling was supposedly turned off. The sketch had been uploaded before the team added an IAM rule denying `aws-external-anthropic:CreateFile` on Claude Platform on AWS.

That rule stops `POST /v1/files` and nothing else. Reading, listing and deleting files are separate actions, and `GetFile` authorizes both metadata and content download. When a workspace must never hold files, a complete lockdown denies the other three file actions as well:

```json
{
  "Effect": "Deny",
  "Action": [
    "aws-external-anthropic:CreateFile",
    "aws-external-anthropic:GetFile",
    "aws-external-anthropic:ListFiles",
    "aws-external-anthropic:DeleteFile"
  ],
  "Resource": "arn:aws:aws-external-anthropic:us-west-2:123456789012:workspace/wrkspc_01AbCdEf23GhIj"
}
```

This statement goes alongside an Allow policy, because a policy made only of Deny statements grants no permissions.